A support-ticket router in Rust has its own job queue that reschedules failed work, so the developer wants Claude calls to fail at once. One exception is the end-of-day summary, which should try harder before giving up.

`max_retries()` in the Anthropic Rust SDK (beta) handles both cases. By default the SDK retries certain errors up to two times. Setting the value on the client builder changes the default for all requests, and `0` disables retries. Setting it on a single call, before `.await`, configures that request only.

```rust
// Configure the default for all requests:
let client = ClientBuilder::from_env().max_retries(0).build()?;
// Or, configure per-request:
let message = client.messages().create(params).max_retries(5).await?;
```

The first line suits the routing calls, leaving repeats to the queue. The second form suits the summary, allowing up to five retries.